No subscription is needed to get regulatory monitoring from Anthropic's regulatory-legal plugin. Free feeds form the base layer for all teams and are enough on their own to complete setup. Teams that pay for a regulatory feed, or that keep CourtListener trackers, have those added as enrichment over the free sources. This arrangement is established in the 2-3 minute feed-sources step, Part 4 of `/regulatory-legal:cold-start-interview` in the claude-for-legal GitHub repository.